Claude Sonnet 4.6 (`claude-sonnet-4-6`) and Claude Haiku 4.5 accept more advisors than any other executor in the beta advisor tool, where the executor performs the task and consults an advisor model. Both allow 17: Claude Mythos and Fable 5.2, 5.1 and 5, Claude Opus 5.6, 5.5, 5, 4.8, 4.7 and 4.6, Claude Sonnet 5.6, 5.5, 5 and 4.6, and Claude Haiku 5.5.